**Is there an API call that shows which Claude Academy courses people in my organization are enrolled in?**

Yes. The Claude API has an endpoint named List Academy Enrollments, which returns the Academy Enrollments belonging to the members of your organization. It sits among the organization endpoints and is called with a GET request:

```
GET /v1/organizations/academy/enrollments
```

An Academy Enrollment is a record of how far one member has progressed in one Claude Academy course. Calling `GET /v1/organizations/academy/enrollments` therefore gives you a list of those member-and-course records for your organization's members.